Four minutes after launch, the test job behind a food-delivery company's release bot finishes. Two calls are outstanding in the conversation: the original `run_tests` call (`toolu_01`), acknowledged earlier with `status: "running"`, and Claude's later call to `wait` (`toolu_02`). The engineer wonders whether they need separate messages.

They don't. With async tools on the Claude Messages API, one `user` message carries two `tool_result` blocks:

```json
{ "role": "user", "content": [
  { "type": "tool_result", "tool_use_id": "toolu_02", "content": "A result arrived." },
  { "type": "tool_result", "tool_use_id": "toolu_01", "content": "227 passed, 1 failed: test_login" }
] }
```

The first block answers the wait call. The second holds the outcome, and because it has no running status, it ends the `run_tests` call.

Until this message is sent, no request is open; the API keeps no connection and measures no timeout. The wait tool is declared as `{ "type": "wait_20261101", "name": "wait" }`, and the model must be Claude Opus 4.8 or newer, such as `claude-opus-5-6`.